A real estate portal rewrites property listings in bulk with Claude. Its developer submits the group, waits until processing is over, and guesses at the obvious method name for fetching the output: `$client->messages->batches->results($batch->id)`. The call doesn't work. The reason is that the Claude API PHP SDK has no `results()` method on `$client->messages->batches`. For the Message Batches API, which handles many message requests submitted as one batch, `resultsStream()` is the only results method in PHP.

The fix is to switch the name and loop over what it yields:

```php
foreach ($client->messages->batches->resultsStream($batch->id) as $entry) {
    echo $entry->customID, ': ', $entry->result->type, "\n";
}
```

Every entry gives her the `customID` label that she assigned to a listing's request, along with the result for that request.